An internal chargeback tool at a media agency shows a detail screen for a single Claude Enterprise cloud session. To display the latest cost code, it pages through the full session list until it finds the matching ID.

The Compliance API has a direct route. A remote session's transcript response includes a `session` object, and `session.tags` holds that session's current tags, the labels its owner set:

```bash
curl --fail-with-body -sS \
  "https://api.anthropic.com/v1/compliance/apps/sessions/remote/cse_01WpQrStUvXyZaBcDeFgHjK6/messages" \
  -H "x-api-key: $ANTHROPIC_COMPLIANCE_ACCESS_KEY" \
  -H "anthropic-version: 2026-10-21"
```

The key needs the `read:compliance_user_data` scope.

One field in this response can mislead: `claude_project_id` is always `null` there, whether or not the session belongs to a project. A session in a project can have `tags` of `{}`. When the tool sees `{}`, it should use the list endpoint, `GET /v1/compliance/apps/sessions/remote`, to see whether the session is in a project.